A PHP developer at a wedding-planning marketplace is porting a colleague's Python helper that manages Claude's vendor-brief instruction folders. Two of the class names from the Python code don't seem to exist on the PHP side.

Both programs use the SDK's beta namespace for the Claude Skills API: `client.beta.skills` in Python and `$client->beta->skills` in PHP. On releases where that namespace no longer sends the `skills-2025-10-02` header (Python SDK 1.2.0 and PHP SDK 0.45.0 onward), responses have the same shapes as the non-beta namespace but carry beta type names. They are `BetaSkill`, `BetaSkillVersion`, `BetaDeletedSkill` and `BetaDeletedSkillVersion`.

PHP differs for the two version types. The port should use `SkillVersion` where Python has `BetaSkillVersion`, and `DeletedSkillVersion` where Python has `BetaDeletedSkillVersion`.